Service account keys on Claude Platform outlive the membership of the person who made them. If the user who created such a key is removed, the key keeps working. Its access follows the service account instead: when the service account is removed from a workspace (a grouping of API usage within an organization), the key stops working in that workspace shortly afterward.